Dreaming is a scheduled process in Claude Managed Agents, launched by Anthropic as a research preview on May 19, 2026. It reviews agent sessions and memory stores, extracts patterns from them, and curates memories so that agents improve over time. How much control to keep is the developer's decision: dreaming can update memory automatically, or the developer can review its changes before they land.